**Model settings from downloads.claude.ai**

On Bedrock, Mantle, Vertex and Foundry, Claude Code began taking its model settings from a signed file hosted on downloads.claude.ai. This behavior arrived with version 2.1.311 on October 26, 2026, and it came with an opt-out. Anyone who doesn't want Claude Code to load that file sets the following variable:

```
CLAUDE_CODE_MODEL_CATALOG=off
```